Aiko's agent fixes bugs for a small mobile app team. It needs the codebase, an uploaded crash log and notes held in a store, and she wants to verify what actually landed in its container and where.

In Claude Managed Agents (beta API), Create Session (`POST /v1/sessions`) takes a `resources` parameter for things to mount into the session's container, and the returned session lists them in its own `resources` array. Each entry has one of three `type` values:

- `github_repository`, with `url`, `mount_path` and an optional `checkout`, which is a branch or a commit
- `file`, with `file_id` and `mount_path`
- `memory_store`, a memory store attached to the session

Aiko's check can branch on `type`. For the repository she compares `url` and `checkout`, allowing for `checkout` to be absent or null, and for the crash log she compares `file_id` and reads `mount_path`.